Questions about how campaigns performed, requests for reports and questions on marketing analytics all point to the same component of the ActiveCampaign plugin for Claude. Four subjects fall within its analysis: engagement trends, email metrics, automation results and campaign performance. The plugin's marketplace listing gives this component the name `reporting-analyst`.